Respond to Review Case, a beta Claude API endpoint, returns a `BetaComplianceReviewCase` object, the record of an organization's messages that Anthropic flagged for review. The example 200 response below uses placeholder values and shows the fields. Its `type` is `"compliance_review_case"`, and each item in `transcripts` has an `item_id` and a `user_profile_id`.

```json
{
  "id": "id",
  "created_at": "2019-12-27T18:11:19.117Z",
  "enforcement_action": {"type": "refusal"},
  "enforcement_actions": [{"type": "refusal"}],
  "organization_id": "organization_id",
  "policy_categories": ["cyber"],
  "status": {"type": "open"},
  "transcripts": [
    {"item_id": "item_id", "user_profile_id": "user_profile_id"}
  ],
  "type": "compliance_review_case",
  "updated_at": "2019-12-27T18:11:19.117Z",
  "workspace_id": "workspace_id"
}
```